SKILL.md is the plain text file that holds the instructions of a skill in Claude. It sits inside the skill's named folder, so a skill called day-planner has its instructions at `day-planner/SKILL.md`. The file tells the AI in plain English how the user wants the job done. Its format is Markdown, which is ordinary text plus a few symbols: `#` marks a heading and `-` marks a list item.

```markdown
# Day planner

## Steps

- Check my email for anything I need to do.
```